**Telling Anthropic whether a governed request may proceed**

A Claude Enterprise organization that uses Inference hooks runs its own HTTPS service, the AI security server, which decides whether inference or a file goes ahead. Approval and rejection share the same status code, HTTP 200, so the decision lives in the JSON body. The required field that carries it is `action`. Sending `{"action": "allow"}` permits the request, while a rejection looks like this:

```json
{
  "action": "deny",
  "deny_reason": "This prompt appears to contain customer payment card data, which your organization's policy does not allow.",
  "reference_id": "scan_01HXPT4R9V"
}
```